In a terminal at a robotics shop, an engineer is testing a hand-typed request for Claude costs on projects labeled `C++ Tools`. The plus signs, the space and the square brackets all need handling before cURL sends the URL.

For project tag filters in the Usage and Cost Analytics API (beta, header `analytics-usage-cost-2026-08-24`), a hand-written URL follows three rules. A value with spaces or other special characters, such as `+` or `&`, is URL-encoded. A `+` or `=` in a key is URL-encoded. And cURL gets the `-g` option so that it sends brackets as written. The filter part becomes:

```
tags[claude_project][stack][]=C%2B%2B%20Tools
```

When the engineer later moves to the SDK or the `ant` CLI, he passes `C++ Tools` unencoded, because both encode keys and values themselves. Either way, the filter's key and value are in the URL and can appear in request logs.